**Why Claude Code refuses prompts and ignores a developer's `apiKeyHelper`**

A signed-in developer starts Claude Code in the terminal and finds every prompt refused, with their own provider settings and `apiKeyHelper` no longer in effect. The organization's gateway or Amazon Bedrock proxy has taken their place. To get prompts accepted, the developer approves the gateway's address and runs `/login`. On a connection that uses the `broker` sign-in flow (the OS identity broker for Microsoft Entra), this takes effect at the first start after an administrator enables **Allow Claude Code to sign in with the browser instead of the Entra broker**.